**Procedure: placing a message thread in a search over Claude API latency levers**

A latency lever is any change meant to shorten a wait. When several levers are tested in combination, a message thread (calls after a conversation's first send only new messages) needs special handling, because it does not combine freely with the others.

1. **List every lever in play** and check each against the thread's field rules and unsupported features.
2. **Mark the clashes.** Part of the request is held fixed by the thread. Levers that alter a setting partway through a conversation conflict with it: a model router, a top-level effort or thinking change, edits to `system` or `tools`. So do hedged requests and client retries, which send the same call twice.
3. **Look for exclusions that matter.** Context editing (clearing older content on the server) and compaction (summarizing history) target the same long conversations that threads do. Where the thread excludes one that the workload needs, build two alternative combinations, one around the thread and one around the other lever, and compare them.
4. **Re-test recall for substitutes.** If the thread combination uses a substitute in place of the excluded lever, the model now reads something different. Check recall on the eval again.
5. **Confirm the thread is live.** The bytes of a second request show whether the API accepted `thread`.
6. **Time full conversations**, on the eval or with the application's own timing. Each continuing call depends on the ID of the last response, so isolated requests can't stand in.